**`Ctrl+C` and `Esc` with a self-paced `/loop` (Claude Code v2.1.295)**

`Ctrl+C` and `Esc` took on distinct roles in Claude Code v2.1.295 at the idle prompt of an attached background session, meaning one whose full conversation you have entered, for example from agent view (research preview). `Ctrl+C` left the pending wakeup of a self-paced `/loop` alone, so pressing it twice detached while the loop kept running. `Esc` stopped the self-paced loop and showed a `Pending wakeup cancelled` notice. Before this release, the first `Ctrl+C` could end the loop without saying so, and `Esc` didn't stop a loop that had moved to the background with the session.